Darius has pointed Claude Desktop at his company's inference gateway, a server that sits between the app and the model. The address is right, yet the gateway rejects the requests, and its owner says that the credential is being presented the wrong way.

The setting to look at is the gateway auth scheme. Claude Desktop v1.3036.0 (2026-04-16) added the enum key `inferenceGatewayAuthScheme` with four values: `auto`, `x-api-key`, `bearer` and `sso`.

With MDM, Darius deploys `inferenceGatewayAuthScheme` by plist or registry. In JSON, used for a local file or bootstrap remote configuration, the path is `inference.credential.authScheme`. If the gateway owner says that it expects bearer authentication, he writes:

```json
{
  "inference": {
    "credential": {
      "authScheme": "bearer"
    }
  }
}
```

For a gateway that expects `x-api-key` or `sso`, he puts that value in the same field.